**Q: I just applied forward proxy settings to our Helm-deployed Claude Enterprise MCP tunnel. What do I run to confirm them, and is checking one pod enough?**

Check every gateway pod, and wait until the rollout is over. First confirm that this list shows no old pod:

```bash
kubectl -n mcp-tunnel get pods -l app.kubernetes.io/component=gateway
```

Then run the tunnel client's `doctor` command, which shows how the client connects to Anthropic, on each pod in the list. Replace `<pod>` with the pod's name:

```bash
kubectl -n mcp-tunnel exec <pod> -c tunnel-client -- \
  /tunnel-client doctor --config /etc/tunnel-client/config/tunnel-client-config.yaml
```

If your install has another name, substitute it for `mcp-tunnel` in both commands. Leave the direct route to Anthropic open until the check passes on each pod.